The Testing plugin in the Claude marketplace connects Claude to Kobiton, a mobile testing platform. Its listing names three uses: managing devices, running automation suites and viewing test results. Among the things the plugin includes is a connection named Kobiton, which connects to api.kobiton.com. The listing, at claude.com/marketplace/plugins/testing, offers the plugin through an "Add to Claude" button.